Claude for Teachers, Anthropic's offering for U.S. K-12 educators, schools and districts, comes with two stated data commitments. Anthropic says that Claude for Teachers data is not used for model training purposes. It also says that student information is protected by its K-12 Data Processing Agreement.